Two weeks before finals, a history major has a semester of lectures, a thick textbook and a pile of course handouts, and no idea how to condense them.

StudyFetch's content processing features address this job. As Anthropic's case study describes the Claude-powered platform, they do three things. The platform analyzes and summarizes lectures, textbooks and course materials. It generates comprehensive study guides and notes. It also creates personalized practice tests based on course content, so the questions come from what the course covers. For this student, that means summaries to shrink the reading, a guide to organize it and tests to check what stuck. The case study also reports the volume involved: with Claude, StudyFetch processed and analyzed thousands of lectures and course materials daily.